**Replying to `stop_reason: tool_use` while a server call is pending**

`stop_reason` set to `tool_use` calls for the usual reply, even if the Claude Messages API response also holds a server tool or MCP connector call with no result yet. Answer every `tool_use` block of the response in one `user` message. With async tools, the first result for a call can be a running result (the call is still in progress), and late results (results delivered afterward for earlier async calls) can travel in that message too. If Claude called the wait tool, don't hold that wait call.